**Planning memo: live search suggestions on Claude Haiku 5.5**

**Feature.** An online shop wants to rewrite shoppers' search queries as they type, using the Claude API. Requests are numerous and simple, and replies must arrive quickly.

**Approach.** Claude Platform offers two general ways to pick a first model. Capability-first opens with a highly capable model, Claude Opus 5.6, and optimizes for efficiency later. Efficiency-first opens with a faster, more cost-effective model such as Claude Haiku 5.5 and upgrades only if a specific capability gap requires it. This memo recommends efficiency-first.

**Reasons.** Efficiency-first is best for initial prototyping and development, tight latency requirements, cost-sensitive implementations, and high-volume straightforward tasks. The feature is in early development, latency-bound, and high in volume. The route permits quick iteration, lowers development cost, and is often sufficient for many common applications. Real-time applications and high-volume intelligent processing are also example use cases for Claude Haiku 5.5, as are subagent tasks and cost-sensitive deployments needing strong reasoning.

**Plan.**

1. Implement on Claude Haiku 5.5.
2. Test the use case thoroughly and check performance against requirements.
3. Write benchmark tests specific to query rewriting. A good evaluation set is the most important step in any decision to upgrade or change models.

**If a capability gap appears.** Run candidate models on the shop's actual prompts and data. Compare accuracy, response quality, and edge-case handling, then weigh performance against cost. One candidate is Claude Sonnet 5.6, whose example use cases are bug fixes, targeted code generation, data analysis, content creation, visual understanding, and agentic tool use.